**Reacting to a classifier's worst open finding**

A Claude Approvals rule can respond to how serious a classifier's open findings are. The scale runs `none`, `minimal`, `low`, `medium`, `high`, `critical`, and the value read is the worst finding that is still open. One requirement applies: the classifier's `tools` list must include `findings`. With that in place, a condition such as `"repo/api_review.severity >= high"` compares the worst finding of `repo/api_review` with `high`, using the `.severity` form. Team and Enterprise plans have access to Claude Approvals as a public beta.